Waiting forever for a message that was dropped on a poor connection would stall a Model Context Protocol (MCP) client. The Tasks design therefore asks clients to apply a reasonable timeout and then rely on the original request's response, which still arrives eventually in the normal request/response flow. The message at risk is `notifications/tasks/created`, the server's signal that polling can start, and the advice comes from SEP-1686. Created on 2025-10-20, that proposal is now a historical record of experimental tasks from the `2025-11-25` specification.